**Leaving unrelated HTTP calls alone during the 1.x upgrade**

Picture a Python file that fetches weather data over `httpx` and also builds a transport for its Claude API client. Upgrading `anthropic` to 1.x affects the transport, because SDK-bound objects must come from the fork `httpx2`, while the weather requests have no reason to move. The answer is two import lines, `import httpx` and `import httpx2`, with each object drawn from the library its destination expects. The weather code is what justifies still declaring `httpx` as a dependency; if it were removed, the declaration would go too.